**Surveying a codebase for migration without changing it**

To get a baseline for a language migration, someone has to time the existing build, yet the code being assessed should stay untouched. Anthropic's Claude Code Migration Kit handles this by allowing exactly one build during the survey, with the typecheck added when it is its own command. Edits and test runs are ruled out, while grep, git log and line counts are fine. Only one file gets written to: `migration/cost-log.tsv`, by appending. These limits belong to prompt 00, the kit's feasibility prompt.